**How does my app find out when something changes, like someone's video status, in the Zoom Video SDK for Windows?**

Event-driven features use a delegate, a class of yours whose callbacks the SDK invokes. There are three steps. Write a class that derives from `IZoomVideoSDKDelegate` and overrides its callbacks, such as `onUserVideoStatusChanged`. Register an instance with `addListener` on the SDK object. After that, events arrive automatically. The Zoom plugin's singleton hierarchy guide (anthropics/knowledge-work-plugins) notes that the delegate has 80+ callbacks.

```cpp
class MyDelegate : public IZoomVideoSDKDelegate {
    void onUserVideoStatusChanged(...) override {
        // React to video status changes
    }
    // ... all 80+ callbacks
};

sdk->addListener(new MyDelegate());
```